Restaurant owners use a dashboard that drafts replies to online reviews. The code grabs the first item in the model's response and drops it into a text box. After an upgrade from Claude Haiku 4.5 to Claude Haiku 5.5, some drafts fail to load, although the request has never said a word about reasoning.

Adaptive thinking, in which the model determines when and how much to think, is on by default for Claude Haiku 5.5. A response can therefore start with one or more `thinking` blocks even when the request doesn't mention thinking. The first content block is no longer reliably the answer.

Skipping to the second block isn't safe either, as the number of leading blocks varies. The developer should loop over the content blocks and select them by their `type` field, passing over those whose type is `thinking`.